**We run several Pushwoosh apps and have Stripe hooked up. My understanding is that Pushwoosh ManyMoney handles the admin side too, including tokens and integrations. Is that right?**

Yes, that's correct. Besides its messaging work, Pushwoosh ManyMoney, the Claude marketplace plugin that connects an AI client to a Pushwoosh project, manages apps, API tokens, access and integrations. Its listing names Stripe, Meta, Segment and Shopify as examples of those integrations. The tool list reflects this with entries such as `create_application`, `create_api_token` and `connect_stripe_integration`. According to the listing, each of these actions runs under your own Pushwoosh permissions.